A live coding tutor built in Python streams hints from Claude. Its `OverloadedError` handler works when a request fails outright, but an error that arrives after text has started flowing skips that handler.

This holds across the Anthropic SDKs: an error event in a Claude API stream never matches a status-specific class, nor the class for an error code (a value naming one specific cause). Those types go by HTTP status and code, and a stream error's status is either the stream's 200 or missing.

Catch the type that covers stream error events instead. That is `APIStatusError` in Python and Ruby, `APIError` in TypeScript, `SseException` in Java, `AnthropicSseException` in C#, and `APIStatusException` in PHP. Then check the error's `type` to tell causes apart. The Python tutor catches `APIStatusError` and branches on `type`.